**Finding out which fields a Linear type has**

When it is unclear what fields a Linear object offers, the GraphQL API can answer directly through schema introspection, in which the schema is queried like data. The following query returns the field names and field types of `Issue`, and the same pattern works for any other type:

```graphql
{ __type(name: "Issue") { fields { name type { name kind ofType { name } } } } }
```

The entry point here is `__type`, which Anthropic's claude-tag-plugins repository shows in the reference for its `linear-api` skill.